Looking through his home directory, Andre spots a JSON file that changes on its own every so often. It was modified right after he told Claude Code that he trusted a newly cloned folder, and again after he flipped an option in a menu. He wonders whether something is wrong.

The file is `~/.claude.json`, and the changes are expected. It holds account details, per-project trust decisions, personal Model Context Protocol (MCP) servers, which connect Claude to external tools, and UI toggles. Claude Code reads it at session start for preferences and MCP servers. It writes back to the file when the user changes a global config option in `/config` or trusts a project folder.

Both of Andre's timestamps match those triggers. When he later wants an MCP server only for himself, this is also the file where it goes.